Several engineers at a game studio have set up places for their agents to run, and nobody is sure how many exist. One of them tracks the setups in a shared spreadsheet that is already out of date, and wants a PHP admin page that shows the real state.

In Claude Managed Agents these setups are environments: each is created with a name and a configuration, and a session refers to one by `environmentID`. The Claude PHP SDK can read them back under its `beta` namespace. One call lists environments for the overview page, and another fetches a single environment by ID for a detail page:

```php
// List environments
$environments = $client->beta->environments->list();

// Retrieve a specific environment
$env = $client->beta->environments->retrieve($environment->id);
```

Environment IDs start with `env_`, and `retrieve` takes that ID as its positional argument.